**Q: I gave up on putting hooks and MCP servers in my agent's frontmatter because I thought `claude --agent` ignored them. Is that still the case?**

That belief is out of date. Two April 2026 releases of Claude Code changed how frontmatter, the configuration block of an agent definition, is handled when the agent runs as the main-thread agent through the `--agent` flag.

- Claude Code 2.1.116 (April 20, 2026) made the agent's `hooks:` frontmatter fire in that mode.
- Claude Code 2.1.117 (April 22, 2026) began loading the agent's `mcpServers` frontmatter for main-thread agent sessions.

The two fields arrived separately, so 2.1.116 brought only the hooks change and 2.1.117 was the first release with both. Run `claude --version` to see which version you have.